"How many users signed up last week?" is a factual lookup of one metric, so it counts as a quick answer. "What's driving the drop in conversion rate?" falls under full analysis, the level for multi-dimensional exploration, trends and comparisons. "Prepare a quarterly business review of our subscription metrics" calls for a formal report: a comprehensive investigation with methodology, caveats and recommendations. These three complexity levels, and the sample questions, come from the `/analyze` skill in Anthropic's Data Analyst plugin, which tells Claude to decide which level a question belongs to.